**`mcp_server_name` in Claude Managed Agents: URL, hostname, or something else?**

It is the `name` that you gave the server in `mcp_servers`. The `mcp_toolset` entry, which grants the agent access to that server's tools, repeats that name, while the URL stays in the server entry:

```json
{
  "mcp_servers": [{ "type": "url", "name": "github", "url": "https://mcp.example.com/github" }],
  "tools": [
    {
      "type": "mcp_toolset",
      "mcp_server_name": "github",
      "default_config": { "permission_policy": { "type": "auto" } }
    }
  ]
}
```

Check the policy before copying this fragment. MCP toolsets default to `always_ask`, which pauses until you confirm a call. The example chooses `auto`, where the server evaluates each call, so calls to that third-party service can run with no one reviewing them.